Supabase MCP is the Model Context Protocol server that the Claude Code Setup plugin's claude-automation-recommender skill recommends for projects using Supabase as their backend or database. The skill detects such a project by finding `@supabase/supabase-js` among its dependencies. It also lists combined auth and database needs, as in user management apps, and real-time features, as in live data sync, as reasons to recommend it. By the skill's account, this server lets Claude query tables, manage auth and interact directly with Supabase storage.